**22 rules, 6 derived fields, 2 uncompilable**

No repair turn was needed when the made-up Northwind Media Network ad policy was compiled, and the notebook printed:

```
round 0: clean

22 rules · 6 derived fields · 2 uncompilable
```

Derived fields are values judged by the model during extraction, and uncompilable entries are clauses that were surfaced rather than turned into rules. These figures came from the sample run in the Claude Cookbook content moderation guide published on August 13, 2026. Because the policy is fictional, its rules illustrate the pattern and are not advertising or compliance requirements.